# How to approve a spend limit increase request with curl

A spend limit in the Claude API is a cap on metered spend for one scope and period. A member blocked by a limit can have a pending increase request, and the beta organization endpoint Approve Spend Limit Increase Request resolves it by writing a new per-user limit for that member.

**1. Get the request ID.** It goes in the URL path. Here it is stored in `SPEND_LIMIT_INCREASE_REQUEST_ID`.

**2. Convert the new limit to minor currency units.** For an organization billed in USD the minor unit is the cent, so $500.00 becomes `"50000"`. Keep the quotation marks, because `amount` is a string and not a JSON number.

**3. Send the call.**

```bash
curl https://api.anthropic.com/v1/organizations/spend_limit_increase_requests/$SPEND_LIMIT_INCREASE_REQUEST_ID/approve \
    -H 'Content-Type: application/json' \
    -H 'anthropic-version: 2026-10-21' \
    -H "Authorization: Bearer $ANTHROPIC_API_KEY" \
    -d '{
          "amount": "50000",
          "period": "monthly"
        }'
```

The key travels as a bearer token in the `Authorization` header. The other two headers declare a JSON body and the API version `2026-10-21`. The `period` field is optional and accepts `"daily"`, `"weekly"` or `"monthly"`. When it is omitted, the period the member was blocked on is used. Anthropic emails the requester unless `suppress_notification` is set.

**4. Confirm the result.** Success is HTTP 200 with an object whose `type` is `"spend_limit_increase_request"` and whose `status` is `"approved"`. The same object holds `id`, `actor`, `created_at`, `period`, `resolution`, `resolved_at`, `resolved_by`, `spend_limit` and `spend_summary`.